**Q: Honestly, my team lives in Excel and one of our systems can't read JSON at all. Does the instrument-data-to-allotrope skill have anything for us?**

It does: the flattened CSV output. This is a 2D tabular representation in which each measurement becomes one row, with the metadata repeated across rows. The skill, found in the bio-research plugin of Anthropic's anthropics/knowledge-work-plugins repository, lists it as best for quick analysis, Excel users and systems without JSON support, which covers both of your cases. You also don't have to give up the structured format. The skill can generate both the flattened CSV and the Allotrope Simple Model (ASM) JSON, an option it offers for maximum flexibility.